After a temporary cap on a Claude workspace has served its purpose, dropping that limiter type from the next update request won't remove it, because unnamed types keep their current values. The type has to be named and explicitly cleared, which hands it back to the organization's limit. Clearing a type that was never overridden is harmless and has no effect. In the Rate Limits API of the Admin API, the clearing entry looks like `{"type": "requests_per_minute", "value": null}` and goes in the `limits` array of `POST /v1/organizations/workspaces/{workspace_id}/rate_limits/{rate_limit_id}`. Claude Platform on AWS lacks this update operation.